**`output_config` effort on Claude Sonnet 5.5**

`output_config={"effort": ...}` is the Messages API parameter that controls how hard Claude Sonnet 5.5 thinks during extended thinking, the step-by-step reasoning that Claude does before its final answer. Effort trades thinking depth against latency and cost. It accepts `"low"`, `"medium"`, `"high"`, `"xhigh"` or `"max"`, and the default is `"high"`. Claude Sonnet 5.5 has no thinking token budget, so there is no `budget_tokens` value to set. In the Python SDK, the parameter sits alongside `thinking` in `client.messages.create`:

```python
thinking={"type": "adaptive"},
output_config={"effort": "medium"},
```